An escape-room designer has a Java service that lets staff edit the allowance on puzzle-writing jobs. Its form rejects any number below the existing allowance, and staff want to trim a $30 job to $15.

The form checks the wrong bound. In Claude Managed Agents (beta), a replacement budget cap on a session created with a budget can be higher or lower than the current cap. What it must strictly exceed is the session's consumed list cost. The amount is in cents, so "500" is $5. With $12 consumed, "1500" is acceptable and "1200" is not.

The field name depends on the SDK language. It is `max_list_cost` in the API, `maxListCost` in Java and PHP, and `MaxListCost` in C# and Go. The Java form should validate `maxListCost` against the consumed cost instead of the old cap.